# Questions about the Claude desktop app on Linux

**Is the Linux app generally available?**
No. Linux support for the Claude desktop app is in beta.

**What does it include?**
It contains Chat, Cowork for longer agentic work, and Claude Code. The desktop form of Claude Code supports live app preview, an integrated terminal and editor, visual diff review, and parallel sessions.

**I use Arch. Can I install it?**
The app targets Debian-based distributions. On Arch, Fedora, and other distributions outside that family, use the Claude Code CLI.

**My Ubuntu runs inside WSL 2. Which app do I want?**
You want the Windows desktop app. Install it on Windows and run your sessions inside the WSL distribution.

**Will Cowork run on ChromeOS or in a container-based Linux environment?**
Those environments commonly lack `/dev/vhost-vsock` and also run a kernel with no module directory under `/lib/modules`. When both are true, Cowork reports that the kernel doesn't include the virtualization support it needs and that this support can't be added manually.

**How do I sign in?**
Use a claude.ai subscription or your organization's SSO, exactly as on macOS and Windows.

**Can I use a Claude API key or a cloud provider instead?**
That setup belongs to Claude Desktop on 3P. It applies to using the desktop app with a Claude API key, an LLM gateway, Microsoft Foundry, Google Cloud's Agent Platform, or Amazon Bedrock in place of a subscription or SSO sign-in.